Tokens that you don't see in the final JSON can still use up a Claude API request's output budget. Thinking, which is on by default for many models, is counted, and output that the response doesn't return can be counted too. If a structured outputs result ends before the JSON is complete, estimate the expected output with thinking included, roughly double it, and send the request again with that figure as `max_tokens`.